**Reading hubs and coverage from a knowledge graph drawing**

Two questions can be answered by looking at a plot of a Claude-built knowledge graph: which entities hold the corpus together, and how varied the extracted entities are. Large nodes answer the first, because they are the highly connected hubs. The spread of colors answers the second, with a mostly single-colored picture meaning a narrow corpus and a good mix meaning that extraction covers people, places and things. The Claude Cookbook knowledge graph guide achieves this in Python with NetworkX by passing degree-based `node_sizes` and type-based `node_colors`, where `COLOR` maps each entity type to a hex color.

```python
pos = nx.spring_layout(G, k=1.5, seed=42)
node_colors = [COLOR[G.nodes[n]["type"]] for n in G.nodes]
node_sizes = [300 + 200 * G.degree(n) for n in G.nodes]
nx.draw_networkx_nodes(G, pos, node_color=node_colors, node_size=node_sizes, alpha=0.9)
```